**`receive_response()` and error results (Python Agent SDK)**

`receive_response()` on a `ClaudeSDKClient` yields an error result without raising an exception in the Python Claude Agent SDK. The error shows up as a `ResultMessage`, the message that ends each response, and its `subtype` field holds a value such as `error_during_execution`. The TypeScript SDK differs: its loop over `query()` throws after yielding an error result for the last response.

```python
async for message in client.receive_response():
    if isinstance(message, ResultMessage) and message.subtype != "success":
        print(f"Response ended with: {message.subtype}")
```